During on-call shifts, Rafael pulls service numbers into Claude Code from a connected monitoring tool. Lately a picture has been showing up beneath each set of numbers. He prefers the results alone and wants to know whether he can make the pictures stop.

What he is seeing is a feature that Anthropic's changelog announced on November 20, 2026: Claude Code shows charts under metrics results from Model Context Protocol (MCP) servers, and his monitoring tool is connected as one of these servers. The charts come from easel, a mod built into Claude Code. Anyone who would rather not see charts under MCP metrics results can turn them off in `/config`, so that is where Rafael goes to change it.